Step 1 (Baseline) of the skill in Anthropic's single-agent-loop-kit repository states that every comparison answers two questions: did the change make things better, and did it break something. The kit is a starter for moving a multi-agent system toward one agent loop, and it scores each change on the same eval before and after. Score, latency and token numbers answer the first question. The second gets answered only where the eval has a task placed to notice the break.